**`BUILTIN_TOOL_NAMES` as a deny list (TypeScript Agent SDK)**

`BUILTIN_TOOL_NAMES`, the alpha list of built-in tool names in Agent SDK v0.3.301 or later, is not a complete inventory of tools. It leaves out MCP tools and some built-in tools. If you build a deny list from it, Claude can still use the tools it omits. To deny every tool, set `disallowedTools: ["*"]` instead.

```typescript
// Incomplete: omitted tools remain usable
const partial = { disallowedTools: [...BUILTIN_TOOL_NAMES] };

// Denies every tool
const all = { disallowedTools: ["*"] };
```